A systems administrator evaluating Asana's AI agents raises a question: if an agent picks up information while working in one person's private project, could a different colleague get that information just by asking? Asana's agents are subject to explicit access controls, as human users are, and they carry an additional safeguard. Asana says an agent's effective access is bounded by the permissions of the person who triggers it. According to Anthropic's article of September 29, 2026, this design lets agents have broad access to public content while minimizing the risk that anyone reaches information an agent learned in a private context. The stated effect is to minimize that risk, and the description of the safeguard is Asana's own.